`cause` holds the underlying exception behind a failed or timed-out connection in the Anthropic Ruby SDK. Read it on `Anthropic::Errors::APIConnectionError` or on that class's subclass, `APITimeoutError`. More generally, the SDK raises a subclass of `Anthropic::Errors::APIError` both when the Claude API can't be reached and when it returns a 4xx or 5xx response.

```ruby
anthropic = Anthropic::Client.new

begin
  anthropic.messages.create(
    max_tokens: 1024,
    messages: [{role: "user", content: "Hello, Claude"}],
    model: :"claude-opus-5-6"
  )
rescue Anthropic::Errors::APIConnectionError => e
  puts e.cause
end
```